**Q: Hi! I want my integration to check a Zoom Events session's livestream settings and change them when needed. What permissions apply there?**

Two granular OAuth scopes apply, one for reading and one for changing. "Get session livestream configuration" uses `zoom_events:read:session_livestream_config`, and "Update session livestream configuration" uses `zoom_events:update:session_livestream_config`. Both mappings appear in the granular scopes reference of the partner-built Zoom plugin in Anthropic's knowledge-work-plugins repository, under the Zoom Events Sessions group. Each scope is also offered with an `:admin` suffix, giving `zoom_events:read:session_livestream_config:admin` and `zoom_events:update:session_livestream_config:admin`. These names differ from the scopes for the session itself, which are `zoom_events:read:session` and `zoom_events:update:session`.